When the Claude Console **Rate limits** page for Claude Platform on AWS offers **Contact sales** where **Request higher limits** should be, and no error appears, one cause is a signed-in IAM principal missing `aws-external-anthropic:ListAccountRateLimitIncreaseRequests`. If the form opens but fails with an error on sending, the principal may be missing `aws-external-anthropic:CreateAccountRateLimitIncreaseRequest`. IAM governs both steps because this feature's requests pass through the AWS gateway.